To learn which upstream sources fed a dashboard or how data pipelines depended on one another, new data scientists on Anthropic's Infrastructure team did not turn to traditional data catalog tools. Anthropic reported on July 24, 2025 that they got up to speed by handing over their whole codebase to Claude Code, an agentic coding tool, which read the CLAUDE.md files, identified the relevant ones and explained those dependencies.